The on-call engineer for a plant-identification app gets two reports within minutes. A teammate at home can't get into the Claude Console, and a new staging server has started logging 403 responses from the Messages API. They look unrelated.

Both come from IP allowlisting, a beta feature that the organization's admin turned on to accept covered requests only from listed IP ranges. A block looks different depending on who hits it. People who connect from a disallowed address see a page titled **Your current network can’t access this organization**. API requests to covered endpoints are rejected; the Messages API, for example, returns a 403 `permission_error` with this message:

```
Your IP address isn't in this organization's allowed range.
```

An admin or owner can add the server's public address to the list, and changes can take up to 15 minutes to apply.